**One cookie or two for Claude sign-in?**

*We have a single session cookie set to `Strict`. I was going to hang the Sign in with Claude values off it. A colleague suggests adding a second cookie. Who's right?*

Your colleague's approach works, and the `Strict` cookie alone doesn't. Sign in with Claude (beta) has you store three values for each sign-in: `state`, `nonce`, and the PKCE code verifier. Whichever cookie ties those values to the browser must arrive on the redirect from `auth.claude.com`, so it needs `SameSite=Lax`.

That cookie is allowed to be separate from everything else. Add one dedicated to the sign-in values, mark it `SameSite=Lax`, and your main session cookie can remain `Strict`.